A new IT support technician wonders what a good follow-up question from a search assistant looks like when a request could mean several unrelated projects. The search-strategy skill in the enterprise-search plugin (GitHub repository anthropics/knowledge-work-plugins) gives Claude an illustrative example built on the ambiguous query "search for the migration":

```
Ambiguous: "search for the migration"
→ "I found references to a few migrations. Are you looking for:
   1. The database migration (Project Phoenix)
   2. The cloud migration (AWS → GCP)
   3. The email migration (Exchange → O365)"
```

The projects are sample content. The reply says that references to several migrations were found and lists them as numbered options: a database, a cloud and an email migration. It remains one focused question, which the skill prefers over guessing when interpretations are genuinely distinct, and the user answers by choosing from the list.